**Launch demos in anthropics/claude-code-playground**

The GitHub repository anthropics/claude-code-playground is a collection of Claude Code setups, skills and demos maintained by the Anthropic DevRel team. One of its directories, `launch-demos/`, is reserved for demos that were shown at model launches. An entry there records more than the result: it gives the exact prompt and the setup that were used, so that a reader can reproduce the demo.

The directory has two levels of organisation. The first level is the model, and the second is the individual demo:

```
launch-demos/<model>/<demo-name>/
```

All demos for one model therefore sit together under that model's folder, each in a subfolder that carries the demo's own name.

Two rules limit what appears in the directory. The first concerns timing: an entry is added on the model's launch day or later. The second concerns scope: entries only ever reference models that are publicly available. A model that the public cannot use yet has no place in `launch-demos/`.

These demos share the status of the rest of the repository, which its README describes as a playground and not an official Anthropic product. Entries are provided as-is, without support and without a guarantee that they still work, and the README warns that examples may break as Claude Code, the Claude API and the models change.